A legal-research startup sends only a handful of calls each minute to the Claude API, but every call carries a very long document. Its engineer, Tomás, counted requests carefully and was puzzled when he still hit a rate limit.

Counting calls covers only one of the three measures. Claude API rate limits are currently measured in three key metrics:

1. Requests per minute (RPM), the number of calls made.
2. Input tokens per minute (ITPM), the tokens sent in.
3. Output tokens per minute (OTPM), the tokens generated in response.

A workload with few requests and large prompts can stay under RPM while going over ITPM. Going over any one of the three produces a 429 error. Tomás should track input and output tokens per minute alongside his request count, and compare all three against the limits for his organization's usage tier.